**Who checks for conflicts when a matter is opened**

Responsibility for conflicts stays with the practitioner or firm when a new matter is opened in Anthropic's employment-legal plugin. The intake asks for details such as client and counterparty and records what the user declares, without checking those answers for conflicts. "Run a conflicts check" is the first item in the list of things that the plugin's matter-workspace skill, published in the claude-for-legal repository, says it does not do.